An astronomy-education app wants shorter, friendlier answers from Claude Fable 5.2. The developer copied the configuration from the Claude Fable 5.1 version, lowered how hard the model works, and found the replies about as long as before.

On Claude Fable 5.2 and Claude Mythos 5.2, the effort parameter (`output_config.effort` in the Messages API) barely changes reply length. Length and tone are changed through the prompt, for instance by asking for three casual sentences.

Two other adjustments apply to these models. Settings from Claude Fable 5.1 shouldn't be carried over; the developer should run an effort sweep, testing the levels against the app's own evals. At `high` effort and above, `max_tokens` should be large, because it is a hard limit on total output, meaning thinking plus response text. Using a small `max_tokens` to force brevity would squeeze the thinking as well.